**Q: We call the Sessions API over raw HTTP from one service and through the Anthropic SDK from another. Only the SDK calls join our traces. Why?**

The `traceparent` header decides it. The Claude API's `anthropic.sessions.<method>` span, of kind `SERVER`, takes as its parent the span named in the request's `traceparent` header. For a request from the SDK, that is the SDK span. Without the header, the API span has no parent, so send `traceparent` on your raw HTTP calls.

The SDK's span has the kind `CLIENT`. Its parent is the span current in your application when it calls the method, or none if no span is current, and its child is the API span. The API span has no children.